The `segments` of a `Transcript.Response` entry mix ordinary text with server tool calls (web search, web fetch, code execution) in Claude for Foundation Models, a beta Swift package for the OS 27 betas. A server tool call is stored as an empty text segment, so ask `claudeServerToolActivity(for:)` first. It yields `nil` for any other segment, which can then be handled as text.

```swift
for case .response(let entry) in session.transcript {
  for segment in entry.segments {
    if let activity = entry.claudeServerToolActivity(for: segment) {
      if case .webSearch(let search) = activity.content { print("Searched for \(search.query)") }
    } else if case .text(let text) = segment {
      print(text.content)
    }
  }
}
```